# Design note: EFS tooling when customers apply to Anthropic directly

**Context.** Platforms that offer Enterprise Frontier Safeguards (EFS) on Claude Platform can be in one of two positions. In one, the platform downloads an eligibility list and marks customers as eligible. In the other, customers apply to Anthropic directly, and the platform gets no list and marks nobody. The same API response means different things in the two cases, so monitoring and support tools need to know which case they are in.

**Error handling.** With direct applications, a 404 error on the newest list version and a 403 error on a mark are both expected. They need no fix, so the tooling raises no alert for them. On a platform that does mark its customers, a 403 on a marking request is a real problem, and the tooling routes it to the Anthropic account team.

**Status display.** A customer's EFS status is the `programs.efs` field of the user profile (`Programs.Efs` in C# and Go). It is `null` when the organization isn't set up for programs or the customer isn't marked as eligible. A direct applicant has no mark, and the status can be empty until Anthropic approves them. A dashboard should therefore show `null` as "no status" and never as "declined", since `null` doesn't reveal whether Anthropic declined the profile. The value `rejected` is what a decline normally looks like on a marked user profile.

**Support flow for a direct applicant with no status.** Support retrieves the individual user profile again, omitting every beta whose name starts with `user-profiles-`, because some of them drop `programs`. The flow skips the search for a mark and skips marking. If the status remains empty, support asks the customer where their application stands.